**Q: A colleague told me every report from Claude's advanced Research takes 45 minutes. True?**

No, 45 minutes is the upper end. In its May 1, 2025 announcement, Anthropic said that advanced Research, the mode in which Claude investigates a request in depth and compiles a report, delivers reports in anywhere from five to 45 minutes. Most reports complete in five to 15 minutes. Claude may take up to 45 minutes for more complex investigations, which Anthropic characterized as work that would typically take hours of manual research.